Someone on a concert-ticketing team edits the chat workspace's cap by hand before each on-sale. The Set Workspace Rate Limits endpoint in Claude's Rate Limits API automates that by setting or clearing a workspace's overrides for one rate limit group. `rate_limit_id` is the top-level `id` of the matching entry in the organization endpoint's response. The `rlg_` `id` nested in `group` is the wrong one. In Python, with an Admin API key:

```python
client = anthropic.Anthropic()

entry = client.organization.workspaces.rate_limits.update(
    "rlt_01NwFawrTvAijwqn8AjKVBPS",
    workspace_id="wrkspc_01JwQvzr7rXLA5AGx3HKfFUJ",
    limits=[{"type": "requests_per_minute", "value": 2000}],
)
```

A change takes effect within about an hour, so the job should run at least that far ahead. The lower of the override and the organization-level limit applies. Claude Platform on AWS doesn't support this endpoint.